A developer at a ferry operator plans to read the removal receipt for an old timetable workspace and learn from it which conversations were touched. The workspace is a project in the new projects experience on Claude Enterprise, and that plan fails: the Compliance API's Delete project response does not name the chats it affects.

Filtering by project is no substitute, since affected chats can sit in any project or in none. The way to find them is through the project's owner, before the delete. Call List chats with the owner's ID and leave out `project_ids[]`:

```
GET /v1/compliance/apps/chats?user_ids[]={user_id}
```

User IDs come from List organization users. The developer then exports the chats worth keeping with Get chat messages, using a Compliance Access Key with `read:compliance_user_data`, and only afterward calls Delete project, which cannot be undone.